**When a Claude Code run depends on hooks**

A run that relies on hooks should not be started in bare mode. Passing the hooks explicitly is no workaround: they stay inactive when given through `--settings`, when placed in the `hooks/hooks.json` or the `hooks` manifest key of a plugin that a flag loads, and when registered as Agent SDK hook callbacks. If hooks from any of those places fail to fire in Claude Code, check the command for the `--bare` flag.